**For the long version of Anthropic's Claude Sonnet 5 triage test, what were the lever settings, and how did the cache hold up under them?**

The thresholds were higher than on the 20-issue job. Compaction triggered at 80,000 input tokens. Context editing cleared at least 40,000 tokens once the prompt passed 50,000 and kept the three most recent tool uses. With prompt caching on and no lever added, 95% of prompt tokens were read from the cache over the long runs. That share fell to 85% with context editing and also to 85% with the prune, the lever that rewrites oversized search results. For the prune, the breakdown was 89% on the first request after a task boundary and 81% on the other requests. The runs date from August 19, 2026.